Writing a runbook for a courier company's Claude Enterprise event collector, a developer needs click-by-click directions that an owner can follow without help. The collector calls the Compliance API, already enabled, with a Compliance Access Key for one organization.

The primary owner or an organization owner follows these steps:

1. Sign in and open claude.ai/admin-settings/api-access (**API** under **Organization settings**).
2. Find the **Keys** section and click **Create key**.
3. Name the key and select one or more scopes. Reading the Activity Feed takes `read:compliance_activities`.
4. Click **Create**.
5. Copy the secret, which starts with `sk-ant-api01-`, into a secrets manager.

The last step cannot wait, because the full secret is displayed only once. The runbook should also state that the key never goes into source control or SIEM forwarder configuration.